**The google-merchant-center skill**

google-merchant-center is the entry-point skill of the Google Merchant Center by Markifact plugin for Claude. Its description begins "Start any Google Merchant Center task through Markifact." The skill has two jobs. It is used to pick the Merchant Center account, and it is used to find the right Google Merchant Center skill for the task, such as the ones for disapprovals, for products, or for promotions and shipping.